A game studio's platform engineer has several hundred Slack channels configured for Claude. His sync job fetches the first page with inherited settings resolved, but its helper function sends only the workspace and the cursor on later requests.

That helper needs a fix. The beta Claude Tag List Slack Channels endpoint of the Claude API paginates with an opaque cursor: the `next_page` value of one response goes, unchanged, into the `page` query parameter of the next request. A cursor resumes only a request with the same `include_inherited` value, so the follow-up must repeat it:

```bash
curl -G https://api.anthropic.com/v1/organizations/claude_tag/slack_channels \
    -H 'anthropic-version: 2026-10-21' \
    -H 'anthropic-beta: experimental-claude-tag-2026-10-21' \
    -H "Authorization: Bearer $ANTHROPIC_API_KEY" \
    -d 'slack_workspace_id=T0123ABCD' \
    -d 'include_inherited=true' \
    --data-urlencode "page=$NEXT_PAGE"
```

Here `$NEXT_PAGE` holds the previous response's `next_page`. To switch to stored-only settings, he starts again without `page`.